**Reference card: reading and changing the token limit on a running tool runner**

A tool runner (beta, in Anthropic's SDKs) holds the request parameters that it will send to the Messages API on its next iteration. Four SDKs expose those parameters in four different ways.

**Go** uses a public field, `runner.Params`. Assign to it between calls to `NextMessage(ctx)`, and the next API request carries the new value. The surrounding loop checks `err` after each call and breaks when the returned message is `nil`, the signal that the conversation is complete.

```go
runner.Params.MaxTokens = 2048
```

**Java** reads through a method, `runner.params()`, and writes a whole new parameter object. Copy the current one with `toBuilder()`, change the field and pass the result to `setNextParams()`. The message just yielded is discarded, and the next iteration sends the new parameters unchanged. This suits a retry after truncation, which Java code detects as shown here.

```java
if (BetaStopReason.MAX_TOKENS.equals(message.stopReason().orElse(null))) {
    long doubled = Math.min(runner.params().maxTokens() * 2, 8192);
    runner.setNextParams(runner.params().toBuilder().maxTokens(doubled).build());
}
```

A complete Java retry also breaks out of the loop once the limit has reached the ceiling.

**PHP** reads with `$runner->getParams()` and writes with `setMessagesParams()`, which skips the runner's automatic append when called inside the loop. Keys are camelCase because they mirror the named parameters of `toolRunner()`: the key is `maxTokens`. A truncated turn is one where `$message->stopReason` equals `BetaStopReason::MAX_TOKENS->value`, using the class from `Anthropic\Beta\Messages\BetaStopReason`.

```php
$current = $runner->getParams()['maxTokens'];
$runner->setMessagesParams(['maxTokens' => min($current * 2, 8192)]);
```

**Ruby** edits the parameters in place.

```ruby
runner.params.update(max_tokens: 2048)
```